Streaming refusals are always on in both the Claude Messages API and Managed Agents. A streaming refusal happens when a safety classifier, which checks a response while it streams, stops that response for a possible policy violation. In the Messages API the stream then ends with `stop_reason` `"refusal"`. In Managed Agents, which supports streaming refusals in beta on the Claude API and Claude Platform on AWS, the refused turn ends and the session goes idle.